**Ordering exercise: put a Kubernetes database swap back in sequence**

These cards describe the swap in a restore of self-hosted Claude Managed Agents, where the database loaded from a backup takes over the current database's name. Arrange them.

- **A.** Run `ANALYZE;`.
- **B.** Scale the servers to zero.
- **C.** Rename both databases.
- **D.** Stop the dispatcher, which manages sandboxes, and end the sandbox pods in each environment.

**Answer: D, B, C, A.** Both stopping steps precede the rename. Otherwise, sessions created since the backup can lose their files before you have copied them.

*Follow-up 1: write card B as commands.* Look up the server Deployment by label, scale it down, and wait for its pods to go away:

```bash
server=$(kubectl -n cma-server get deployment -l anthropic.com/role=server -o jsonpath='{.items[*].metadata.name}')
echo "$server"
kubectl -n cma-server scale deployment/$server --replicas=0
kubectl -n cma-server wait --for=delete pod -l anthropic.com/role=server --timeout=90s
```

*Follow-up 2: the `echo` line prints nothing. What do you check?* Whether `kubectl` is pointed at the right cluster.

*Follow-up 3: D and B are complete, yet card C fails because a database is in use. What now?* Something else still holds a connection, for example a connection pooler. Close what `pg_stat_activity` lists, then rerun each `ALTER DATABASE ... RENAME` statement that failed.

*Follow-up 4: card A prints warnings about system tables. Is the restore broken?* No, those warnings can be ignored. The statement rebuilds the statistics that PostgreSQL plans queries with, and you run it connected to `<database>` as `<role>`, the names in the server's connection string.